`renewed` and `changed` are two values of `action` on the Claude Compliance API activity `org_security_control_attestation_updated` (`GET /v1/compliance/activities`), and they overlap. `renewed` means that an administrator saved the security control attestation again with the same status, but such a save can also be recorded as `changed`. `changed` means that an administrator replaced the attestation, either with another status or, when `status` and `previous_status` are equal, with the same one.